**Q: I searched Claude's ICD-10 connector for "diabetes" and the plain E11 entry never showed up. Is the search broken?**

The search is behaving as designed. In Claude's ICD-10 connector, the `search_codes` tool returns only HIPAA-valid codes by default when you search by description. Category headers, the shorter grouping codes that cannot be billed, are left out, and "E11" is one of them. The same tool accepts three kinds of input for diagnoses or procedures: a description such as "myocardial infarction", an exact code, or a prefix. A prefix search lets you explore a code family, for example "E11" for Type 2 diabetes codes or "0DT" for gastrointestinal resection procedures.